**I heard the Zoom plugin's RTMS skill uses one guide for both transcription services and recording. Is that so?**

That's correct. In the zoom-rtms skill, part of the Zoom plugin in the anthropics/knowledge-work-plugins repository, the AI Integration guide (`examples/ai-integration.md`) appears in both paths for Zoom Realtime Media Streams (RTMS).

For meeting transcripts, the skill points to that guide for Whisper, Deepgram and AssemblyAI, after the SDK Quickstart and the transcript configuration in `references/media-types.md`. For recording meetings, it starts with audio and video configuration in the Media Types reference, continues with the SDK Quickstart for receiving media, and ends at the AI Integration guide's gap-filled recording section, linked as `examples/ai-integration.md#audio-recording`.